# Support ticket: new MCP server unreachable on Docker Compose

**Reported by Ilya:** I added a route to our Claude Enterprise MCP tunnel stack, which runs on Docker Compose. The server's address is `100.64.13.7`, and `mcp-proxy` logs `IP validation failed`. Can I set `disable_ip_validation` and move on?

**Response from Noor:** Please leave validation on. It is what protects `mcp-proxy` against server-side request forgery, and both `disable_ip_validation` and an `allowed_ips` entry of `0.0.0.0/0` remove that protection.

The message appears because the proxy connects only to addresses in `upstream.allowed_ips`, which takes IPv4 addresses or ranges. Its default is `10.0.0.0/8`, `172.16.0.0/12` and `192.168.0.0/16`, and your server is outside all three. First confirm that the address is legitimate, for example that it belongs to a Kubernetes Service range outside RFC 1918. If it isn't, don't allow it.

**Ilya:** It is in our cluster's Service range, `100.64.12.0/22`. Our older servers are all on `10.x` addresses.

**Noor:** Then list the narrowest range that covers it, plus the private range for the older servers. Your list takes the place of all the defaults, so leaving out `10.0.0.0/8` would cut those servers off.

```yaml
upstream:
  allowed_ips:
    - 10.0.0.0/8
    - 100.64.12.0/22
```

On Compose these lines belong at the top level of `config/mcp-proxy.yaml`. If the file has an `upstream` key, for instance for `tls.ca_file`, merge into it so that only one exists. A `ca_file` bundle reaches the container through a read-only bind mount on the `mcp-proxy` service, and this edit doesn't affect it.

Finally, apply the change, since the running stack doesn't use the ranges until then.

**Status:** Resolved.